Should this tunnel be migrated, and by which path? For an MCP tunnel in Claude Enterprise, the first answer is yes when its release is outside the supported ones or when a later release is needed. The second answer shouldn't be guessed, since instructions written for another starting point can cut the tunnel off. It is read from what the tunnel's own page displays, at https://claude.ai/admin-settings/tunnels, under **Organization settings > Tunnels**.